**`gcloud auth application-default print-access-token` for Update Agent**

The command `gcloud auth application-default print-access-token` supplies the credential for an Update Agent request on Google Cloud (Anthropic managed). Update Agent is the beta Managed Agents endpoint for editing an agent. Its curl call runs the command inline and sends the output as a bearer token:

```bash
-H "Authorization: Bearer $(gcloud auth application-default print-access-token)"
```

This Google application-default access token is used instead of an Anthropic API key.